`SearchResultBlockParam`, `TextBlockParam`, `ToolUseBlockParam` and `ToolResultBlockParam` are typed params in `anthropic.types`, part of the Claude Python SDK. Together they build a Messages API conversation containing search results, meaning your own content that Claude can cite. For a result returned by a tool, the `SearchResultBlockParam` goes in the `content` list of a `ToolResultBlockParam`.

```python
from anthropic.types import (
    SearchResultBlockParam,
    TextBlockParam,
    ToolResultBlockParam,
    ToolUseBlockParam,
)

call = ToolUseBlockParam(
    type="tool_use",
    id="toolu_01A09q90qw90lq917835lq9",
    name="search_knowledge_base",
    input={"query": "Acme Dashboard pricing plans"},
)
reply = ToolResultBlockParam(
    type="tool_result",
    tool_use_id="toolu_01A09q90qw90lq917835lq9",
    content=[
        SearchResultBlockParam(
            type="search_result",
            source="https://docs.company.com/pricing",
            title="Pricing Plans",
            content=[TextBlockParam(type="text", text="The Starter plan is $10 per user per month.")],
            citations={"enabled": True},
        )
    ],
)
```